When a new task in Claude Desktop on third-party (3P) stops before the app has saved it, its folder is left on the device without a session record. The app can clean up that leftover folder once its contents have gone unchanged for the longer of the chat and task retention periods. The cleanup depends on two keys being set together, `chatSessionRetentionDays` and `taskSessionRetentionDays`.